**The results helper and the last message (Claude Messages API, async tools)**

The results helper writes `tool_result` blocks into the history of an async tool loop, a program that calls the Claude Messages API directly and runs slow tools in the background. Its choice turns on the last message. When a response from Claude stands after the most recent results, the helper appends a fresh `user` message. When no response follows those results, it reuses the `user` message that holds them, and a call's newer result takes the place of its older one. Such a loop needs a model that supports async tools.